**Viewport pixels versus desktop screenshot pixels**

The same pair of numbers can point at two different places when Claude controls both a browser and a desktop. Desktop screenshot pixels are the coordinate system of the computer use tool, and viewport pixels are the coordinate system of the browser use tool. Each works independently of the other. A Messages API request may list both, provided the model accepts the computer use version you pick, along with your own tools and other tools from Anthropic. The browser side is declared with the `browser_toolset_20260801` entry in `tools`.